**Are there any examples of students' grades going up with Solvely?**

Anthropic's case study of Solvely.ai, a learning platform powered by Claude, gives two individual examples. One physics student went from a 62% on their first midterm to a B average and said, "Instead of copying answers, I'm learning to solve problems on my own." One AP Calculus student improved from C to B+ within two months and credited the step-by-step teaching: "The breakdown of each step and explanation of WHY we do each part made everything click." Each result describes a single student.